**One precondition and three steps for downloading grant verification keys**

Key retrieval for a Claude Managed Agents workload authorization grant (a beta JWT that identifies an agent and its organization) has a gate in front of it: the `iss` claim must already match an issuer URL saved for one of your customers. Past that gate, the authorization server does three things:

1. Request `/.well-known/openid-configuration` under the matched URL.
2. Compare the returned `issuer` value with that URL and require equality.
3. Fetch the key set from the location given in `jwks_uri`.

A grant with an `iss` you never stored triggers no key fetch.